Some tools take nested input yet must be callable from Claude's scripts through the Claude API's programmatic tool calling, which needs `code_execution_20260120` or a newer version and rejects schemas that refer back to themselves. The nesting can move into prose: swap the self-referencing property for `{"type": "object"}` and use its `description` to spell out the shape. Alternatively, write the levels out to a set depth and let the deepest level's `description` cover anything further. Either edit removes the recursive `$ref` cycle from the tool's `input_schema`.